A backend developer at a furniture retailer wants Claude, accessed through Amazon Bedrock, to answer "Is this desk in stock?" from live warehouse numbers. His first design sketch shows one call out and one finished answer back.

Tool use, the feature that lets Claude access outside information, takes more than a single exchange. It is a flow of multiple back-and-forth communications between his server and Claude, in four steps:

1. Initial request: the server sends Claude the question along with instructions on how to get extra data.
2. Tool request: Claude analyzes the question and asks for the specific external data it needs.
3. Data retrieval: the server runs code to fetch the stock figures and sends them back.
4. Final response: Claude uses that data to provide a complete, informed answer.